**`safeguards_storage` value `none` (Anthropic Ruby SDK)**

`safeguards_storage` is a field on a Workspace, and `none` is one of its values. The Anthropic Ruby SDK added `none` to that field in version 2.23.0, which was released on 2026-12-18. The release notes gave zero data retention as the purpose of the new value.